**When a Zoom Virtual Agent conversation is over, calling the end function is all the cleanup I need, right?**

Not quite, because the last step has two parts. The virtual-agent skill of the Zoom plugin for Claude closes its seven-step Zoom Virtual Agent lifecycle by ending the session with `endChat` and also detaching the event handlers. Its wording for step seven is "End session (`endChat`) and detach handlers." The lifecycle has the host app register event callbacks at step three, once the Zoom Campaign SDK (`zcc-sdk.js`) is ready, and detaching handlers is the teardown at the other end. A host app that calls `endChat` but leaves its handlers attached has completed only half of that final step.